**Troubleshooting: the audit trail for Claude's bash tool has gaps**

An application using `bash_20250124` executes the shell commands that Claude requests, and it should log each command and its output so that what ran can be audited. Compare a faulty Python implementation against this reference, where `session.execute_command` runs a command in the persistent shell:

```python
import logging

logging.basicConfig(level=logging.INFO, format="%(asctime)s %(message)s")


def execute_and_log(session, command):
    logging.info("command=%r", command)
    output = session.execute_command(command)
    logging.info("output=%r", output[:200])
    return output
```

**No records can be found afterward.** This configuration writes to `stderr` by default. Point the records at a file or at your logging pipeline to retain them.

**Some commands never appear.** Look for code paths that call the session directly. All commands should be routed through the one wrapper.

**The command that froze the shell is absent.** The log call probably sits after execution. Record the command beforehand, as the first `logging.info` line does, so that a hang or a broken session still leaves an entry.

**Logged output looks cut off.** That is intended. `output[:200]` stores the first 200 characters, while the function returns the complete `output` to its caller.

**A record can't be matched to a request.** The reference format holds only a timestamp and a message. Add the identifiers your application uses, such as the end user and the `tool_use_id` of the call.

**A secret reached Claude although logging was in place.** Logging and redaction are separate controls. Since `execute_and_log` returns output untouched, remove credentials and other secrets before building the `tool_result`.